**Briefing: who builds what at Base44 with Claude Fable 5**

*The company.* Base44 runs a vibe-coding platform on which people of any technical ability can create full stack applications and websites. Some customers are small businesses that employ no developers, and others are companies using it to build full SaaS products.

*The change.* Anthropic's July 2026 customer story reported that complex work on Base44's own platform had spread beyond its engineering team. Because the team trusted Claude Fable 5 with complex tasks, Head of Product Yoav Orlev had begun encouraging product managers and designers to build in parts of the platform they had earlier been unwilling to touch for fear of breaking anything.

*The case in point.* A product manager wanted to bring native mobile app building inside Base44 and gave the job to Claude Fable 5. Roughly two and a half hours later he had a working environment. It amounted to about 90% of what the team needed to move to production.

*The controls.* People still stood between the model's output and a release. Claude Fable 5 carried out the tasks, while Orlev's team reviewed the code, tested it, and approved it before it shipped.

*Orlev's assessment.* "Fable has given us the confidence to make bolder moves with the business," he said. He added: "It's bringing the product to a whole new area and possibilities that before that we were, I would say, scared to do."